**Studying retrieval with the Claude API**

Text chunking strategies, text embeddings and BM25 lexical search are among the retrieval topics that Claude Academy teaches for developers working with the Claude API. The lessons introduce Retrieval Augmented Generation (RAG), lay out the full RAG flow, implement that flow, and finish with a multi-index RAG pipeline. In the course "Building with the Claude API," they form the module called "RAG and Agentic Search."